**My company uses Claude Enterprise. When I log in from Claude Code, the browser says `Authorization failed` and `Claude Code access has not been granted for this account. Contact your administrator.` I figured reinstalling or editing my settings would clear it, but no luck. What did I misconfigure?**

Nothing on your side. That message means your Claude Enterprise organization has set your role to Custom, and none of the custom roles assigned to your groups grants Claude Code.

A person on the Custom role receives access only from those custom roles. The block therefore sits in the organization's role assignments, and no change you make inside Claude Code resolves it. An Owner of your Claude organization has to change your access before the login can succeed.